Tom set up a new access level for court interpreters in Claude for government, entered the spending amounts, and skipped the rest of the form. The interpreters now say they can't use any model at all.

The field he skipped is **Allowed models**. On a self-managed seat tier, which is a bundle of model access and spend limits that the organization creates itself, this setting controls which Claude models users on the tier may use. Leaving it empty gives those users no model access. Tom fixes it by going to **People > Tiers** in the organization admin portal, opening the tier, and choosing models in its **Edit** form. He should check the labels as he chooses, because Claude Desktop's model picker leaves out models marked **Deprecated**. The tier should allow at least one model that isn't deprecated.